**An older colleague told me JVM system properties are the tidier, safer place for secrets. True for an Anthropic key in Java?**

Not when the property is passed as a `-D` flag. The flag is part of the command line, and other users of the same computer might be able to read that. For the Anthropic Java SDK, a credential that lives outside your code belongs in an environment variable: `ANTHROPIC_API_KEY` for an API key or `ANTHROPIC_AUTH_TOKEN` for an access token.

When you switch, remove the old flag from your start script too. A system property outranks its matching environment variable, so if both `anthropic.apiKey` and `ANTHROPIC_API_KEY` are set, the SDK uses the property's value.